# Code review: a team runbook for Claude Code background sessions

A teammate submitted this draft for recovering background sessions in Claude Code's agent view (research preview, opened with `claude agents`):

```bash
# Session shows "Not logged in"
claude daemon stop --any --keep-workers
# later, from any shell:
claude agents

# Session shows "No LLM gateway" (gateway set in project settings)
claude respawn <id>

# .claude/worktrees/ is filling up
git worktree list
```

**`Not logged in` block.** This fix is for cases where interactive sessions authenticate normally. Add a first step: confirm that `/login` has been run or an API key is configured. "Later" is wrong, since `claude agents` should start the fresh supervisor (the process that runs background sessions) within about a minute of the stop. "Any shell" is wrong for anyone authenticating with an environment variable such as `CLAUDE_CODE_OAUTH_TOKEN`; they need a shell where it is set. The ending is also missing: run `claude respawn <id>`, then resend the message.

**`No LLM gateway` block.** The session is missing `ANTHROPIC_BASE_URL`, and the draft skips the step that supplies it. When agent view was used in a project whose settings set the gateway, first place `ANTHROPIC_BASE_URL` and its credential in the `env` block of `~/.claude/settings.json`, or of `.claude/settings.local.json` in the session's own project. A respawned session reads both files. The respawn can then run from any directory.

**Worktree block.** Listing deletes nothing. State that the command runs in the project directory, and follow it with `git worktree remove <path>` for each leftover entry. Add a comment that directories git no longer recognizes won't be listed and need manual removal.